Suppose a Claude API response streams for 4 minutes and the application then wants to reuse the same cached prefix. The next request has to start within roughly 1 minute of that response finishing, given a 5-minute entry. The window is that short because prompt caching measures an entry's lifetime from the beginning of the request that wrote or read it, and time spent generating counts against it.